### Ways a policy executable can break

Problems can arise before, during, or after Claude Code runs a policy executable. Beforehand, `path` may violate its rules or point to no regular file; since that lookup counts against `timeoutMs`, a hung network mount is enough. During the run, the program may never start (a non-executable file, for instance), outlast `timeoutMs`, or return a non-zero exit code. Its output can also be at fault: over 1 MiB on either stdout or stderr, stdout that is anything but one JSON object, or an unrepairable schema violation in `managedSettings`. Claude Code treats each as a failed `policyHelper` run.